**Q: I understand that Claude projects hold files and chats, but what do people actually use them for? Is it only office work?**

They cover personal goals too. At work, a project can manage a new product from ideation to launch, such as an eco-friendly water bottle, or support content creation that stays consistent across platforms. An educator can design a course, organizing materials and improving them iteratively. At home, you can track and plan personal finances, with Claude analyzing spending patterns and helping with calculations, or manage a kitchen renovation, including design ideas, budget calculations and a record of decisions. In each case the project keeps the related information in one place for Claude to work with.